An app that lets users paste text of any length might want to display a cost estimate before it submits the text to Claude. It needs the input token count first, ahead of the actual `client.messages.create` call. In the Claude API TypeScript SDK (`@anthropic-ai/sdk`), the method that supplies this advance count is `client.messages.countTokens`.

```typescript
const countResponse = await client.messages.countTokens({
  model: "claude-opus-5-6",
  messages: [{ role: "user", content: pastedText }],
  system: "You are a helpful editor.",
});
console.log(`Input tokens: ${countResponse.input_tokens}`);
```